Personal connectors in Claude Tag are the connectors on a member's own claude.ai account. They are separate from the Claude Tag connectors that an Owner or a Claude Tag admin configures for Slack. Claude can use a member's personal connectors in a channel for that member's own requests, after the member allows it. Claude Tag is available on Team and Enterprise plans.